BILL has a listing in the Claude marketplace at claude.com/marketplace/plugins/bill, where it carries the tagline "Finance answers, where you are". The listing describes what happens once BILL is connected to Claude: the user gains visibility into three areas of their company's finances, namely payables, receivables and spend. An "Add to Claude" button appears on the listing page.